**I've only ever sent a version header and my key to the Claude API. Is that enough to read a user profile's encryption keys and buckets for Google Cloud's Agent Platform with curl?**

Not for this endpoint. Get Google-Managed Data Controls is in beta, so requests must include `google-managed-data-controls-2026-09-01` in the `anthropic-beta` header. A working call looks like this:

```bash
curl https://api.anthropic.com/v1/user_profiles/$USER_PROFILE_ID/providers/google/data_controls \
    -H 'anthropic-version: 2026-10-21' \
    -H 'anthropic-beta: user-profiles-2026-09-04,google-managed-data-controls-2026-09-01' \
    -H "Authorization: Bearer $ANTHROPIC_API_KEY"
```

Set `USER_PROFILE_ID` to the profile's `uprof_...` ID. The response describes that profile's encryption keys and storage buckets for Claude on Google Cloud's Agent Platform, with each region's status.